**Help desk lead here: do I need to warn people before our own encryption key goes live in Claude?**

*IT says it's a back-end change nobody will see. I've heard that one before.*

Your caution is reasonable. Customer-managed encryption keys (CMEK) let Anthropic encrypt certain data at rest with a key your organization holds, and using one can turn some features off or change how they work. The affected features depend on the product, so a list drawn up for Claude Platform shouldn't be assumed to describe Claude Enterprise, or the reverse. Have IT look up the features your people rely on in the CMEK coverage for your product. Do this ahead of time, because attaching a key can't be undone.